**LLM-based grading, with experts as the final check**

LLM-based grading uses a large language model (LLM) such as Claude to score generated legal summaries against a rubric. Teams can tailor the rubric to their specific needs, with accuracy, completeness and coherence as typical factors. Legal experts offer another route: in addition to writing reference summaries, they can evaluate the generated ones. That human evaluation is expensive and time-consuming at scale, so it is often applied to only a few summaries as a validation check before deploying to production.